The Fast Mode Node Example in the Zoom plugin's scribe skill ends its `/transcribe` handler by relaying what Zoom Scribe returned. It reads the response body as text without parsing it, sets the outgoing status to the HTTP status code that Zoom sent, marks the content type as `application/json`, and sends the text to the caller. The same two lines follow both the multipart and the JSON request.

```js
const text = await response.text();
res.status(response.status).type('application/json').send(text);
```